**Decision guide: local or remote when an MCP server needs auth**

These questions draw on the auth reference of the `build-mcp-server` skill in Anthropic's mcp-server-dev plugin, which names three auth tiers: no auth or a static API key (Tier 1), OAuth 2.0 via Client ID Metadata Document (CIMD, Tier 2, preferred), and OAuth 2.0 via Dynamic Client Registration (DCR, Tier 3).

**Is a static key enough?** If so, stay at Tier 1. The user supplies the key once at setup and the server reads it from an environment variable such as `process.env.UPSTREAM_API_KEY`, throwing an error when it is unset. Deployment is then unconstrained by auth, since this works for remote servers, local stdio servers and MCPB bundles (a local stdio server packaged with its runtime).

**Is OAuth required?** Lean hard toward remote HTTP. The reference says auth is the reason most people end up needing a remote server even when a local one would be simpler, because redirects, token storage and refresh work cleanly with a real hosted endpoint to redirect back to.

**Is there a strong hosting preference?** Without one, the reference calls an MCP-focused hosting provider with built-in DCR/CIMD support usually the fastest path to a working OAuth-protected server. Several such providers run the authorization server while the developer implements tool logic. Their docs should be checked for current capabilities.

**Must it be local and use OAuth?** It can be done by opening a browser, catching the redirect on a localhost port and keeping the token in the OS keychain. It is fragile: headless and remote environments break it, each user repeats the flow, and refresh and revocation are not centralized. Use the localhost-redirect helper in `@modelcontextprotocol/sdk`, and package with MCPB so the runtime is predictable.